**Troubleshooting: features that worked on the Claude API but not on Bedrock's `bedrock-runtime` endpoint**

Code ported to Claude on Amazon Bedrock's `bedrock-runtime` endpoint can depend on something the endpoint handles differently. Check these causes.

**The Rust client calls a model numbered 4.6 or lower.** With Anthropic's Rust SDK, those models require an `anthropic-version` header of `bedrock-2023-05-31` on the client builder. A builder that authenticates with a bearer token looks like this:

```rust
use anthropic::platforms::bedrock;

let client = bedrock::ClientBuilder::from_env()
    .auth(bedrock::Auth::ApiKey("your-bearer-token".into()))
    .region("us-west-2")
    .default_header("anthropic-version", "bedrock-2023-05-31")
    .build()?;
```

**The user profile ID travels in a header.** On `bedrock-runtime` the ID belongs in the request body. Confirm as well that the model is one that accepts a user profile ID, since user profiles are supported only on those models.

**The request sets `cache_control` at the top level.** That field turns on automatic prompt caching, which this endpoint lacks. Switch to explicit cache breakpoints, because prompt caching itself is supported.

**An image or document is referenced by URL or through the Files API.** Both input sources are unsupported on `bedrock-runtime`.

**The code counts tokens the way it did on the Claude API.** Here, counting is done by calling Amazon Bedrock's `CountTokens` API from an AWS SDK. It covers select models, so verify that yours is included.